A fintech company uses Claude to summarize regulatory notices for its legal team. Reviewers mark problems with a single "wrong" label. The developer cannot tell whether a flagged summary misstated what the notice says or misused a legal term or reference.

Two suggested success criteria for legal summarization with Claude separate those cases. Factual correctness means that the summary accurately represents the facts, legal concepts and key points in the document. Legal precision means that terminology and references to statutes, case law or regulations are correct and aligned with legal standards. A summary that gives the wrong deadline from a notice fails on factual correctness. One that names the wrong regulation number falls short on legal precision. The developer gives reviewers a separate field for each criterion.